**If a nurse sends every AI-drafted reply exactly as written, that's a warning sign rather than a success. Is that Epic's view?**

That matches what Seth Hain, SVP of R&D at Epic, told Anthropic. Epic has a capability that gives physicians and nurses drafts so they can quickly respond to messages from patients. Hain said an individual who uses those drafts without any edit a hundred percent of the time is doing it incorrectly. He added that the opposite extreme is also incorrect: someone who uses any of the drafts zero percent of the time. His conclusion was that organizations have to be able to monitor this usage, which he offered as an example of watching AI on an ongoing basis.